**Swapping the stand-in test runner for a real one**

*I've got Anthropic's Python async tool loop working with its fake `run_tests`. Now I'll return the real runner's output as the result content. Anything to change besides the function body?*

Yes, escape the output's angle brackets before it goes into a `tool_result`. Real output from a background tool, such as the text a test run prints, is untrusted. The stand-in skips that step because it returns a fixed summary, and a comment marks the spot:

```python
def run_tests(package: str) -> str:
    if stop.wait(timeout=10):
        raise RuntimeError("The test run was stopped.")
    # Real output is untrusted: escape its angle brackets.
    return f"{package}: 227 passed, 1 failed (test_login)"
```

Whatever this function returns becomes the `content` that your loop sends to Claude through the Messages API. In that code, `stop` is a shared `threading.Event`.